**Slash entries that adapt to your codebase**

Some of the `/name` entries that ship with Claude Code run fixed logic, and others give Claude a detailed prompt and let it decide how to carry out the work. The first kind are built-in commands. The second kind can read files, spawn agents, and adjust to the codebase in front of them, and Claude Code calls them bundled skills. `/debug`, `/loop`, `/batch`, and `/code-review` all belong to this prompt-based group.